Mei-Ling looks after an older monorepo that still uses Yarn 1.x on Linux. After a colleague adds the TypeScript Agent SDK, she notices that the install is much larger than expected and that `node_modules/@anthropic-ai` holds two Linux platform packages. She worries that the wrong one will run.

The cause is npm's `libc` field, which lets a package manager choose between the platform package for glibc and the one for musl, the two C library variants on Linux. Yarn 1.x doesn't apply that field, and neither do some other package managers. With such a tool, installing `@anthropic-ai/claude-agent-sdk` on Linux brings in both the glibc and musl packages, which roughly doubles the install size.

The extra package costs disk space but doesn't break anything on current releases: on Agent SDK v0.2.141 or later, the SDK still launches the correct variant. Mei-Ling confirms that the repository is on v0.2.141 or newer.